Finding music, a package, or an asset in a library and then installing it is one task that a Lens developer can handle with a Claude marketplace plugin. Looking up help and best practices is another, done by querying Lens Studio's knowledge base. The plugin whose listing claims both of these features is the Lens Studio AI extension, an agentic AI system for Snapchat and Spectacles Lenses.